Several senior developers refuse to give up the editor they have used for years, and their CTO asks how long such resistance lasted elsewhere.

Anthropic's case study on Gumroad, the creator e-commerce platform, offers one timeline. Some Gumroad engineers were initially reluctant to switch their Integrated Development Environment, the application in which code is written, to one that would support Claude. Every engineer has since switched.

Founder and CEO Sahil Lavingia said people had to try it themselves: "There's no way to know how delicious something is without tasting it." He described pushing for that personally: "To achieve that, I had to do a little 'Founder Mode' — but it did not take more than a couple months for the entire team of 30+ people to be on board."